Several code executions, or several web searches, can take place between the moment an application sends one request to the Claude API and the moment it first hears back. Claude iterates on Anthropic's infrastructure during that interval, and the application is not contacted between steps. This many-operations-per-request pattern comes from server-executed tools such as `code_execution` and `web_search`, whose loop runs on the server up to an iteration limit.